**How to fill in the EFS storage settings on Claude Platform**

A workspace using Enterprise Frontier Safeguards (EFS, beta) has two storage settings on the **Enterprise Frontier Safeguards** card. These steps are for Claude Platform.

1. **Choose a bucket under Sealed Safety Data storage.** The setting tells Anthropic where to send Sealed Safety Data, the encrypted prompts, responses, and model reasoning. You must set it, and it offers only storage that you own.

2. **Decide on Safety Case and Transcript storage.** This second setting directs Safety Cases and Transcripts (readable copies of prompts and responses). Claude Platform treats it as optional. EFS requires it on Claude Platform on AWS and on Claude Models on Google Cloud (Anthropic managed), so skipping it doesn't carry over to those platforms.

3. **Reuse the first bucket if it qualifies.** On Amazon S3, you can select the same bucket if it can receive Transcripts and Safety Cases. On Google Cloud Storage, you can select it if the Data retention page shows that setting. The selection can be made when you first save or at a later time.

4. **Check API access before leaving it empty.** **Not copied to your storage** means Anthropic doesn't copy Transcripts and Safety Cases to your storage. Without a bucket here, Safety Cases reach your team only if your organization has access to the Safety Cases API.

5. **Plan for an outage.** While Anthropic can't write to the Safety Case and Transcript storage, neither Transcripts nor Safety Cases arrive there. On Claude Platform, as on Claude Platform on AWS, that failure alone leaves requests unblocked.